**Using the max timestamp as a cursor loses messages**

*Years of sync jobs taught me to save the highest `updated_at` and resume there. With Compliance API remote sessions I'm seeing gaps. Why?*

That cursor is unreliable on the Claude Enterprise remote session list. A session's `updated_at` can fall behind its real activity, by 1 hour or more during a long turn, and an earlier time for one session can be stored after a later time for another.

Save each run's start time. For the next `order_by=updated_at` request, set `updated_at.gte` roughly 2 hours earlier than the start of the last completed run. Completed means `next_page` reached `null` and you fetched the transcripts. The initial default-order listing counts as a run. A completed run that began at 10:00 gives the next one about 08:00.